An impatient seller wants offers for his engineering firm within five days. His banker thinks that is too tight, but she also does not want dates that slide, and she looks for a reference point on how long buyers are normally given.

The process-letter skill offers one. It belongs to the Investment Banking plugin in Anthropic's anthropics/financial-services repository and drafts bid instructions for sell-side M&A processes. Its note reads: "Deadlines should be firm but reasonable — typically 2-3 weeks for IOIs, 3-4 weeks for final bids". An IOI is a first-round indication of interest, while final bids are the binding offers submitted after diligence. The ranges are described as typical, not fixed. In the initial process letter or IOI instructions, the chosen deadline goes under Submission Details as both a date and a time.